**We don't use Helm releases at all, just `kubectl apply`. The MCP tunnel upgrade steps only show Helm and Docker Compose. Are we out of luck?**

Follow the Helm instructions. For Claude Enterprise MCP tunnels, installs managed with `kubectl apply` (including Kustomize) or Argo CD use the Helm steps wherever their own tool has none.

These defaults hold unless a step says otherwise:

* Helm commands assume `values.yaml` and the name `mcp-tunnel`.
* An install with another name uses that name in place of `mcp-tunnel` in every step and command, including those on linked pages.
* Docker Compose commands run in the install's deployment directory.

With Argo CD or applied `helm template` output, nothing stops chart 3 from replacing a research preview install of chart 2, so check the install you name.